**An owner archived one of our Claude project tag keys. Did that wipe the tag from our projects, and will my sync job fail when it resends the old values?**

No on both counts. In the project tags beta of the Claude Admin API, archiving a tag key or a value leaves every project as it was. Projects keep their tags, and the API goes on returning them.

Your sync job can also resend what is already there. Sending a value that a project already has changes nothing and always succeeds, even when the tag key or the value is archived. That guarantee covers values already on that specific project.